**`pause_turn` and the send method, by language**

`pause_turn` is a stop reason that the SDK thread helper can resume on a Claude message thread, the beta feature that holds a conversation on the server between requests. Resuming takes one call to the helper's send method, passing no messages. The method's name varies:

- Go and C#: `Send()`
- Ruby: `send_message()`
- Python and the other SDKs: `send()`